**None of the stock Claude Code themes suit me. What do I put in `theme` to select a custom one, including one that ships in a plugin?**

Prefix the value with `custom:`. The `theme` setting accepts two such forms, `"custom:<slug>"` and `"custom:<plugin-name>:<slug>"`, where the slug identifies the theme. They select a custom theme that comes from `~/.claude/themes/` or from a plugin. For a theme whose slug is `my-theme` (a placeholder), the settings entry would be:

```json
{
  "theme": "custom:my-theme"
}
```

The longer form places the plugin's name between `custom` and the slug. As with built-in values such as `"dark"` or `"light-ansi"`, the key is valid in any settings file: user, project, local, or managed.